Comparing a session's `status` with a string such as `running` assumes that the field holds a string, and on a self-hosted Claude Managed Agents server it sometimes holds an object. (C# and Go spell the field `Status`.) When that happens to an agent's open sessions, expect `400` errors too if you start a session, send a message, or confirm a tool call. Both effects last while the agent is paused.